**Q: Can Claude Cowork produce our quarterly call themes brief on its own, so it's ready before planning?**

Yes, as a scheduled task. Type /schedule in the prompt, or open Scheduled in the Cowork sidebar. This example uses /call-summary, the Sales plugin skill that clusters call transcripts into themes, on quarter folders kept under `Calls`:

```
/schedule Every Monday at 9am, if a new quarter folder exists under Calls, run /call-summary on the previous quarter's folder and write the themes brief there. Include a section on what's new versus last quarter.
```

The task runs every Monday at 9:00 AM and writes the brief when a new quarter folder has appeared. That timing gets the themes to people before planning, when they are most useful.